Backwards compatibility is the reason a Model Context Protocol (MCP) tool often sends the same data twice. Under version 2026-07-28, a tool returning structured content SHOULD supply it in a second form, as serialized JSON. The JSON value goes in `structuredContent`, and the serialized string goes in the `content` field, inside an item of type `"text"` called a TextContent block.

```json
{
  "structuredContent": { "basket_id": "bsk_a1b2c3" },
  "content": [
    { "type": "text", "text": "{\"basket_id\": \"bsk_a1b2c3\"}" }
  ]
}
```